A scheduled job can keep a SIEM (security information and event management system) supplied with Security posture events by pulling them from Anthropic's Compliance API. Check two things about the credential first: it is a Compliance Access Key covering the organization, and its scopes include `read:org_audit` or `read:compliance_activities`. One of the two is enough. With such a key, the job repeatedly polls the Activity Feed at `GET https://api.anthropic.com/v1/compliance/activities`.